Listing resources through the Claude API never gives an interactively signed-in user a view across workspaces: the results cover only what belongs to the workspace of the token in use. The limit comes from how the token is issued. It is bound to one organization and no more than one workspace when it is minted by `ant auth login`, the interactive sign-in command of the Anthropic CLI (`ant`). Work in several workspaces therefore calls for a separate profile (a saved login) for each.